Before trying to make Claude API calls faster, ask who is waiting for the result. A job that tags support tickets overnight, with the output read the next morning, has nobody waiting on any single request, so shaving seconds off each call is the wrong goal. For traffic like this, the relevant tools are Batch Processing and cost optimization, which the `/claude-api` skill covers through its `cost-optimize` subcommand.